**The API won't catch an outdated tag**

Nothing on Anthropic's side checks whether `ref_3` still matches an element in your browser. If a lookup in your application's reference mapping comes up empty while it serves the browser use tool (`browser_toolset_20260801`), the application has to tell Claude, and `claude-haiku-5-5` or another supported model then re-reads the page for new tags. The mechanism is an error result, with wording along these lines:

```text
Error: ref_3 is stale or not found on the current page. Re-read the page to get fresh references.
```